**Do I have to turn `deletion_protection` off before dropping a Claude Tag channel from Terraform state? I want the channel to stay alive.**

You can leave it on. The `deletion_protection` argument of `anthropic_beta_claude_tag_slack_channel` doesn't stop either way of ending management while keeping the channel. One way is a Terraform `removed` block. The other is to remove the resource from state and only then delete its block:

```shell
terraform state rm anthropic_beta_claude_tag_slack_channel.support
```

Order matters here, because deleting the resource block first is an action that destroys the channel resource. Both methods also work for `anthropic_beta_claude_tag_bundle_target`, where they keep the Bundle attached instead of detaching it. All of this applies to the Claude Tag API, in beta and for Claude Enterprise organizations only.